**A coworker's TypeScript agent uses `outputFormat` to get JSON back. I'm working in Python, so what's the equivalent?**

The Python Claude Agent SDK spells the structured outputs option `output_format` and takes it through `ClaudeAgentOptions`. Its value is a dictionary with `"type": "json_schema"` and your JSON Schema under `"schema"`. Iterate the messages with `async for`, and read the validated data from the `ResultMessage`.

```python
import asyncio
from claude_agent_sdk import query, ClaudeAgentOptions, ResultMessage

schema = {
    "type": "object",
    "properties": {"company_name": {"type": "string"}},
    "required": ["company_name"],
}


async def main():
    try:
        async for message in query(
            prompt="Research Anthropic and provide key company information",
            options=ClaudeAgentOptions(
                output_format={"type": "json_schema", "schema": schema}
            ),
        ):
            if (
                isinstance(message, ResultMessage)
                and not message.is_error
                and message.structured_output
            ):
                print(message.structured_output)
    except Exception as error:
        print(f"Session ended with an error: {error}")


asyncio.run(main())
```

The `try`/`except` is there because a single-shot `query()` raises after yielding an error result.